# Runbook: rolling out user profiles with the Claude Code subcommand

This runbook uses the `user-profiles` subcommand of the Claude API skill, bundled with Claude Code, to add user profiles to a codebase. A user profile is the Claude Platform record whose `uprof_` ID marks requests as belonging to one end customer.

**Stage 1: line up access**

- Identify the organization that serves your end customers, because the profiles are created there. Your account team, or Anthropic support if you have none, can say whether your own usage needs a separate organization.
- For creating and managing profiles, obtain an access token for that organization with the `workspace:developer` scope, for example through Workload Identity Federation. Confirm that the credential has the developer role or higher. Skip the Admin API key, which this work doesn't need.
- For sending IDs, any credential from the same organization that can call the Messages API is enough.

**Stage 2: generate the change**

1. Run `claude update`.
2. In the repository that builds your requests, start Claude Code and run `/claude-api user-profiles`.
3. Read the plan. Edits begin after you approve it.
4. Answer its prompt before test traffic goes out, since it asks before sending API requests.

**Stage 3: engineer review**

An engineer should review the new code. Two things deserve a close look. First, `POST /v1/user_profiles` isn't idempotent: a repeated call produces another profile even when `reference_id` matches an existing one, so the code must store the returned ID and reuse it. Second, each profile must exist before the first request that carries its ID, and onboarding is a common place to create it.

**Stage 4: switch it on**

Merging isn't the last step. The generated code sends no IDs until you enable the setting that the subcommand names in its final report.